**Q: I'm new to Managed Agents on Amazon Bedrock and keep running into the term "memory store." What is one, and how does my agent get connected to it?**

A memory store (object type `memory_store`) is a named container for agent memories in the Claude API beta on Amazon Bedrock. You create it with `POST /anthropic/v1/memory_stores`, and the response includes a unique `id` such as `memstore_01Wf3kQ8tZxB2mVr7HcJ4aNd`.

The connection to an agent is made at the session level. You attach the store to a session through that session's `resources[]` list, identifying the store by its `id`. In sessions that attach the store, the agent is shown the store's name and description. Save the `id` from the create response, since that value is what you use for attaching.